Engineers at a drone-mapping company on Claude Enterprise run coding sessions on their own laptops. A tooling developer wants those conversations retrievable later, and so far has asked colleagues to paste transcripts into a shared folder.

Enabling the Compliance API addresses this. It starts activity recording, and for Claude Enterprise organizations it also starts transcript capture for local sessions, meaning sessions that run on users' machines.

The person who enables it, and where, depends on one condition:

- By default, the primary owner enables it on the API settings page in claude.ai (**API** under **Organization settings**, at `claude.ai/admin-settings/api-access`).
- If the parent organization is enrolled in Centralized Management, a parent organization owner enables it at `admin.claude.com/api-keys` instead.

The developer checks the enrollment first and sends the request to the matching owner.